A logistics startup's engineer merged the customs helper into the main agent and lost a few tasks that used to pass. He needs to know where to look. For a fold, where a subagent becomes a skill plus tools, that scores close or worse on a few tasks, Anthropic's single-agent-loop-kit says to read those traces and names four usual causes. The skill description may not trigger. A rule may have been dropped. A tool may return too little. Or the main agent may be answering a neighbouring domain's question with a tool it just gained. To work on the wording, `/claude-api hillclimb` can iterate on the skill and tool descriptions against the eval. The agent running the kit recommends the fix, and if the person agrees, it makes the fix and reruns the eval as the next variant.